**Swapping in a smaller Claude model is a one-line change that always makes things faster, isn't it?**

Neither half holds. A faster model isn't automatically a faster task, and moving to another model on the Claude API is a migration, not a one-line edit. Model choice is a valid latency lever when the current model is larger than the task needs, for instance on a routine ticket-tagging job. Evaluate it by sweeping model and effort together on your project's eval, trying combinations rather than changing the model alone. Time each combination beside your current setup in the same run, on the same tasks, and judge it by time per completed task with quality intact.